**My Bedrock code has sent `"type": "enabled"` with `budget_tokens` for ages. After switching to Claude Opus 5 I get a 400 error. What broke?**

Manual extended thinking configuration is being phased out. Where `thinking.type: "enabled"` with `budget_tokens` stands depends on the model:

- **Claude Opus 4.6 and Claude Sonnet 4.6:** deprecated.
- **Claude Opus 4.7 and later, including Claude Opus 5 and Claude Sonnet 5:** not supported, and the request is rejected with a 400 error.

Use `thinking.type: "adaptive"` with the effort parameter instead. Claude then decides how much to reason, and effort gives it soft guidance. In Python on Amazon Bedrock, this turns on adaptive thinking and shows the reasoning text:

```python
additional_model_fields["thinking"] = {
    "type": "adaptive",
    "display": "summarized"
}
```